Step 4 of the international-expansion skill in Anthropic's employment-legal plugin is the country-specific briefing request. Rather than drawing on a stored country reference table, it produces a structured request addressed to outside counsel. The stated reason is that substantive local law varies by country, by role and headcount, and by industry, and that it changes frequently. Claude is instructed to treat every country as one that requires verification and not to rely on the skill's own knowledge.